A contractor is trying out a Claude apps gateway on a host that has no IAM role attached. The client handed him AWS keys and a session token for Amazon Bedrock, and he has to get them into the gateway.

A `bedrock` upstream in `gateway.yaml` preferably uses `auth: {}`, the AWS SDK's default credential chain, but it also accepts explicit credentials. `${VAR}` references an environment variable that is resolved at boot:

```yaml
upstreams:
  - provider: bedrock
    region: us-east-1
    auth:
      aws_access_key_id: ${AWS_AKID}
      aws_secret_access_key: ${AWS_SK}
      aws_session_token: ${AWS_ST}
```

A Bedrock API bearer token works too, as `aws_bearer_token: ${AWS_BEARER_TOKEN}` under `auth:`. He could instead pass credentials through the `AWS_ACCESS_KEY_ID`, `AWS_SECRET_ACCESS_KEY`, and `AWS_SESSION_TOKEN` environment variables. In production, the gateway pod should get an IAM role instead of static keys embedded in a container image.